**Q: Tool names in a Python MCP server: camelCase or snake_case?**

Use snake_case, meaning lowercase words joined by underscores. That is the recommendation of the Python MCP Server Implementation Guide in Anthropic's mcp-builder skill, part of the anthropics/skills repository. The guide also asks that tool names be clear and action-oriented. Its three examples are "search_users", "create_project" and "get_channel_info", and each one opens with a verb that states what the tool does.

With FastMCP, the framework from the official MCP Python SDK, the name is set through the `name` argument of the `@mcp.tool` decorator:

```python
@mcp.tool(name="search_users", annotations={...})
```